**Testing whether an H&E marker is prognostic**

Whether plasmocyte density is associated with overall survival in bladder carcinoma is a question about the prognostic value of a marker based on H&E slides. It can be tested with survival analysis that divides patients by a feature, for instance a specific cell density or a spatial score. Claude performs such analyses, under Research Use Only terms, when connected to Owkin's Pathology Explorer agent through the Owkin connector.